Seeing a cost mid-month that used to appear only after the month closed does not mean that a Claude Enterprise organization was billed extra; the charge is the same one, reported sooner. Finding `null` where a `product`, `context_window` or `model` value was expected is also intended for data from November 1, 2026 (UTC), so integration code should accept it. Both behaviors date from the December 22, 2026 update to cost and usage reports in the Claude Enterprise Analytics API and the Usage and Cost Analytics API.